# Glossary: signature terms for Claude Managed Agents workload authorization grants

**Workload authorization grant.** A short-lived JWT that Anthropic sends to an OAuth token endpoint so that an agent in Claude Managed Agents can get an access token for an MCP server. Grants are in beta and available by request. A decoded header looks like this:

```json
{
  "alg": "ES256",
  "typ": "oauth-wag+jwt",
  "kid": "key-..."
}
```

**`typ`.** The header that labels the JWT's type. Its value must be `oauth-wag+jwt`.

**`platform`.** A claim, set by Anthropic, with the value `managed_agents`.

**`alg`.** The signing algorithm. It must equal the `alg` of the verifying key, currently `ES256`. Never accept `none` or an HMAC algorithm.

**`kid`.** The identifier of the key that verifies the signature. A `kid` that you don't recognize is a signal to refresh your key set.

**Customer issuer.** An Anthropic URL that identifies the organization running the agents. It appears in `iss`. Fetch keys only after `iss` matches a customer issuer that you have stored.

**`/.well-known/openid-configuration`.** The document that you read under the customer issuer URL. Confirm that its `issuer` equals that URL before going further.

**`jwks_uri`.** The entry in that document that tells you where to fetch the signing keys.

**Key rotation.** Anthropic replaces its signing keys over time. Refresh the key set regularly, in addition to refreshing on an unfamiliar `kid`.

**Unrecognized claim.** Any claim in the grant that your server doesn't know. Ignore it. This differs from an unrecognized `kid`, which prompts a key refresh.